Three administrators at a publishing house share the job of editing Claude Desktop settings, and they track who saved what in a spreadsheet that is always out of date. Yusuf, one of the three, wants a record that doesn't depend on memory.

The Compliance API's Activity Feed records this kind of event in an Enterprise Admin Console deployment. It holds events such as Claude sign-ins, role changes, and saves of the Claude Desktop configuration and permission policies. An event can include the email addresses of the people involved and the IP address and user agent of the person who acted.

Timing matters. Anthropic stores Activity Feed events only when they happen while the **Compliance API** switch is on, so Yusuf needs it on before the saves he wants recorded. Turning the switch off later doesn't delete events that Anthropic has already recorded.